**Design note: thinking in a long-running debugging agent**

This note covers how thinking figures in an agent that investigates failing tests with tools, built on Claude Opus 5.6 (`claude-opus-5-6`).

**Why thinking matters here.** Thinking is Claude's equivalent of scratch paper: Claude works the problem out first, decides for itself how much work the request needs, and keeps that work apart from the answer. Debugging and agent work are multi-step tasks, which is the category that gains the most from the feature.

**Reasoning between tool calls.** An agent learns something each time a tool returns. Claude can think after each tool result, a behavior named interleaved thinking. In our case, Claude can read a test log, reason about it, and then choose its next action.

**Option A: Managed Agents.** Thinking is always on in this product, and Managed Agents sets the configuration. The agent definition offers no `thinking` field, so our definition would contain no thinking settings.

**Option B: Messages API.** We set the `thinking` parameter ourselves and handle the `thinking` content blocks in each response. Every such block carries a `signature`, an encrypted copy of the full thinking that Claude can resume from in a later turn. Our loop would send the blocks back unchanged, and they are required when we return tool results.

**Triggers for revisiting the settings under Option B.** We would adjust thinking in any of four cases:

1. Users cannot tell what is going on during a long agent task.
2. Engineers want to see how Claude reached a diagnosis.
3. Hard bugs receive shallow answers.
4. Routine requests cost us more reasoning than they need.